**Four wrong assumptions about Claude Tag Bundles**

Each claim here sounds reasonable and is false. The corrections apply to Claude Tag and to the Claude Tag API, which is in beta for Claude Enterprise organizations only. A Bundle is a named set of instructions, repositories, plugins, credentials, and domain entries.

**"Splitting plugins over several Bundles lets a session load more of them."** The ceiling of 200 plugins belongs to the session and counts all of its Bundles together. Once a session has loaded 200, it loads no more.

**"A Claude Tag admin can delete any Bundle."** Claude Tag admins and organization owners both create, edit, and delete Bundles in claude.ai, with one exception. If a channel rule applies the Bundle to channels by name, only an organization owner can delete it. Channel managers and on-call members have a narrower role, with limited changes to some Bundles.

**"A `404` means that the Bundle doesn't exist."** The API returns `404` for Bundles that Claude Tag manages for itself, and it leaves them out of lists. Claude Tag creates a channel's own Bundle this way, and people edit it in claude.ai.

**"Encryption key restrictions begin only when a key is in use."** An organization that is merely approved for a customer-managed encryption key (CMEK) gets `400` `cmek_not_ruled_out` on a request that adds, unless a higher-ranked restriction such as zero data retention decides the response first. The same holds for a setup in which Anthropic cannot rule out such a key. These organizations are allowed requests that only remove, whereas an organization that uses CMEK can get `403` even for those.